Claude Sonnet 5 launched at introductory pricing, which Anthropic set at $2 per million input tokens and $10 per million output tokens. Input tokens are the units of text sent to the model, and output tokens are the units it generates. Anthropic's changelog stated that these rates applied through August 31, so they are launch rates with an end date.